The pull-based approach to Claude ticket routing, where your code fetches the latest tickets on a schedule and routes them at pull time, is easier to implement than the webhook-driven push-based approach. Its weakness lies in the pull frequency. Set too high, the frequency might produce unnecessary calls to the support ticket system. Set too low, it might make routing overly slow.